Grace handles marketing for a small budgeting startup and has been asked to gather images for the listing of its MCP app, a server whose widgets render inline in chat. She has two JPEGs, each 800px wide, showing the whole window with her typed question at the top.

Those images miss every screenshot requirement in the directory checklist of the `build-mcp-app` skill, part of the `mcp-server-dev` plugin in anthropics/claude-plugins-official. A submission to the Claude connector directory needs 3–5 screenshots in PNG format. Each must be at least 1000px wide and cropped to the app response only, with no prompt text in frame. The checklist names each of its items a hard review criterion. Grace retakes four captures as PNGs, confirms that each is still 1000px or wider after cropping, and leaves her question out of the frame.